Before a Ruby script can build a client and send a message to Claude, it has to load the library that provides them. The introductory example does this at the top of the file:

```ruby
require "bundler/setup"
require "anthropic"
```

`bundler/setup` is required on the first line, and the second line brings in `anthropic`, the gem of the Anthropic SDK for Ruby, which gives Ruby 3.2.0+ applications access to the Claude API.